Whether a document is handed to the opposing party or held back as privileged is a choice that the attorney makes and carries out. Advice is the only part left to the reviewing tool, which neither produces documents nor withholds them. This is how privilege-log-review describes its own role. It is the skill for first-pass privilege log review in the litigation-legal plugin of Anthropic's claude-for-legal repository.